The most important page of an equity research initiation report is the first one, according to a template in Anthropic's anthropics/financial-services repository, and it should not be written as a traditional executive summary. That opening page is instead an "Investment Update", also called a "Company Update", laid out in an institutional format that the template attributes to professional equity research firms. The document making this claim is `assets/report-template.md` in the initiating-coverage skill of the equity-research plugin.